The same event matters differently to someone proving a claim and someone disproving it, although the timeline itself favors neither side. For that reason the output opens with the line `Significance tags applied from [plaintiff / defense] perspective.` The perspective comes from the practice profile's `## Side` setting or a per-matter override, and the user is asked to choose whenever the setting is "both" or "varies". Statement of Facts variants follow the side default absent other instructions from the user. The chronology skill of the litigation-legal plugin, in Anthropic's anthropics/claude-for-legal repository, sets out this approach.